A finance lead at a growing job shop is reviewing a proposed data link and asks whether it will keep working, and keep costing the same, if order volume climbs.

For a tier 5 connector, one of the numbered tiers in the Claude for Manufacturing custom-connector skill, the failure table names two problems. The connector can run into task limits on the plan tier. It also carries a per-task cost that scales with volume nobody budgeted for. Both bear directly on the finance lead's question about higher volume. The skill tells Claude to state the failure mode for the tier that was built before handover, so these two points are what she should hear before a tier 5 connector becomes hers.